**`workspaces` on a telemetry destination**

`workspaces` states which of an organization's workspaces a Claude API telemetry destination (a registered OpenTelemetry endpoint) covers. Type `all` has no list and covers every workspace, including the default workspace, archived workspaces and workspaces created later. Type `include` covers the workspaces on its list and no others. Type `exclude` covers every workspace except those on its list, so a workspace created later is covered until it is added to the list.

```json
"workspaces": {
  "type": "all"
}
```